`https://api.zoom.us/v2/meetings/{meetingId}` is the Zoom REST endpoint called in Step 1 of the Zoom plugin's Linux Meeting SDK bot flow. A GET request carrying an `Authorization: Bearer` access token returns the meeting details, from which the bot stores the meeting number, password and start time. If the REST API call fails, the plugin's guide says to abort, since the bot cannot proceed without meeting info.

```bash
curl "https://api.zoom.us/v2/meetings/{meetingId}" \
  -H "Authorization: Bearer YOUR_ACCESS_TOKEN"
```